A marketer requests a newsletter, asks for the second paragraph to be redone, and then steers the piece toward an unrelated subject. A colleague describes a lighthouse in a storm and receives a video of that scene. In both products the end customer chooses what gets made. Claude Platform, which divides offerings into promptable and non-promptable, treats these two, the open-ended drafting tool and the video generator, as typical promptable offerings.